**`output_config.effort` and the prompt cache**

The top-level `output_config.effort` setting on the Claude API affects prompt caching because the effort level is rendered into the prompt. Changing it between requests invalidates the cache. There are two ways to keep cache hits. One is to hold the effort level constant for the whole conversation. The other is a per-message effort change, which keeps the cache; that feature is in beta and works only on models that support it.